A PowerPoint download from Claude Slides keeps some parts of the deck editable and changes or drops others. Text boxes, tables, pictures, slide backgrounds and speaker notes can still be edited in PowerPoint. Charts, icons and shapes become pictures. Slide transitions are left out, and so are skipped slides, meaning those marked with Skip slide to omit them without deleting them.